"Where are the numbers?" asks a developer at a language-learning company. Her agent generates flashcard decks for forty topics at once, and she has logged every batch event hoping to chart consumption per batch. None of the logged events holds a figure.

She is reading the wrong object. In Claude Managed Agents (beta), the batch is a dynamic workflow run, which divides many-piece work among threads, each a context-isolated event stream. The `workflow_run` events carry no usage figures. Each of the run's threads reports its own `usage`, so her chart should be built from those per-thread values.

A session's threads have their own endpoints: `GET /v1/sessions/{sid}/threads` lists them, and `GET /v1/sessions/{sid}/threads/{tid}` retrieves one. The run's model requests also count toward the session's usage and budget, so that consumption is part of the session's total as well.